An extra hillclimb results page is a static HTML file built beyond `report.html` for an eval hillclimb, the round-by-round improvement of a Claude app against an eval set. It reports gaps in its data plainly. Where a cost could not be computed, the page says "not measured" and never shows `$0`. Attempts that errored or were truncated are counted, and those counts sit next to the mean scores without ever being folded into them.